**Q: So the fiat gap on each row is just the token gap times the unit price? Checking before I explain it to my team.**

That's correct for the tres-recon-gaps skill in the TRES Finance plugin for Claude Code. For every row it computes:

```
fiatGap = reconciliation (token gap) × fiatValue.unitPrice
```

Both inputs come from the TRES Finance `assetBalance` query. That query returns `calculatedBalance`, `historicalBalance`, `reconciliation` (the gap measured in tokens) and a `fiatValue` object holding `value`, `unitPrice` and `fiatCurrency`. The multiplier is `unitPrice`, not `value`. As an illustration, a `reconciliation` of 3 tokens at a `unitPrice` of 50 gives a `fiatGap` of 150. The skill requests these values with currency `"usd"`.